**Only one schema, yet frequent compilation errors**

*I thought schema compilation errors for Claude JSON outputs only hit people sending lots of different schemas. We use exactly one, in a workspace with a customer-managed encryption key, and still get them. What's going on?*

Many different schemas are just one cause. Certain structured outputs requests are more likely to get the 429 `rate_limit_error` (code `schema_compilation_rate_limit_exceeded`) or a 529 error before Claude runs, even with a single schema:

- Requests on Claude Models on Google Cloud (Google managed) or Amazon Bedrock
- Requests from an organization with HIPAA readiness enabled
- Requests in a workspace with a customer-managed encryption key

Your setup matches the third item. Send these requests more slowly, and retry later when one fails.